On a fresh laptop, a teaching assistant runs a script meant to build Word handouts, and it stops because the library it needs is not there. He was following docx-js.md, the "DOCX Library Tutorial" in the docx skill of the Resume Generator demo from Anthropic's claude-agent-sdk-demos repository.

That tutorial assumes the `docx` library has already been installed globally. When it has not been, one command fixes it:

```bash
npm install -g docx
```

After that, the classes a script uses are pulled in with `require('docx')`. The tutorial's import list is long and covers documents, text, tables, images, headers and footers. A handout script might take this subset:

```javascript
const { Document, Packer, Paragraph, TextRun, Table, ImageRun,
        Header, Footer, AlignmentType, HeadingLevel } = require('docx');
```